**Design note: rollout order for tool context features in a high-volume Claude Platform agent**

This note sets out a reasonable order for adopting the Claude API's four tool context features. They can run side by side, since each solves a different part of the problem, so every stage adds to the earlier ones.

**Stage 1, from the start: prompt caching.** Cache the tool definitions immediately. A cache write costs 25 percent more than base input pricing, and the second request that hits the cache pays that back.

**Stage 2: tool search.** This feature loads tool definitions on demand. The trigger is reaching 10 or more tools, or seeing baseline context usage become noticeable.

**Stage 3: context editing.** Add it once individual conversations run long enough that early results stop being relevant. It deletes old `tool_result` blocks (the blocks that return tool output) from the history after they have done their job, and it needs no restart of the conversation. Agent loops that yield hundreds of intermediate results are the typical case.

**Stage 4: programmatic tool calling.** Consider it when repetitive chains of small tool calls appear that could run as one batch. Because the calls run inside one script, their intermediate results stay out of the conversation history entirely.

A long-running agent that has reached the third stage has tool search limiting how many definitions are loaded, prompt caching spreading the cost of the remaining ones over many requests, and context editing trimming stale results while the conversation grows.